An HR business partner at a logistics company has a signed-off candidate and a draft letter with a clause barring work for competitors. She wants someone to look it over before it goes out, including whether the clause suits the state where the new hire lives.

The employment-legal plugin in Anthropic's claude-for-legal GitHub repository has a skill for this, called hiring-review. It reviews an offer letter and any restrictive covenants, such as a non-compete, and includes a jurisdiction check. She invokes it as `/hiring-review` with either the offer letter file or a description of the hire. It is also meant to be used when someone says "review this offer", "can we use a non-compete here", "check this offer letter" or "hiring in [state]", or simply attaches an offer. What comes back is a draft for attorney review, not a legal conclusion.